The "5-10 Rule" is a sizing guideline in the comps-analysis skill, part of the market-researcher plugin in Anthropic's financial-services GitHub repository. It calls for 5 operating metrics (Revenue, Growth and 2-3 margin or efficiency metrics) and 5 valuation metrics (Market Cap, Enterprise Value or EV, and 3 multiples), giving 10 total columns in a comparable company analysis. The skill warns that more than 15 metrics probably includes noise and says to "Edit ruthlessly."